**Ignoring unwanted press jobs doesn't cancel them**

At a print shop, an agent queues poster jobs through a custom tool. When a customer withdraws an order, the app interrupts the session and simply never replies to the outstanding requests.

In Claude Managed Agents (beta), those requests come from threads of a workflow run, an agent-written program running many agents. After `user.interrupt`, a thread's tool call might still wait on the client, so each one needs an answer, including the unwanted ones. A call that asks for confirmation is canceled by denying it. An allowed custom tool call is canceled with an error result that says why. In the Python SDK, where `event` is the `agent.custom_tool_use` event:

```python
client.beta.sessions.events.send(
    session_id,
    events=[{
        "type": "user.custom_tool_result",
        "custom_tool_use_id": event.id,
        "is_error": True,
        "content": [{"type": "text", "text": "Canceled: the customer withdrew the order."}],
    }],
)
```

For a denial, send `user.tool_confirmation` with `"result": "deny"`.